Every time Rafael starts Claude Code in the cloud for his data pipeline project, his first message is the same: install these packages and set these variables. He keeps the text in a note and pastes it in, and when he forgets, the first test run fails.

A setup script handles this. In Claude Code cloud sessions and in Claude Desktop, he can add a script that runs before each new cloud session. It can install dependencies, configure settings and set environment variables, so the environment is prepared before the session begins. Rafael moves the steps from his note into the script. One exception matters: the script is skipped on resume. It runs only ahead of new cloud sessions, so he should not count on it executing again when he returns to an existing session.